**How to stop an MCP `subscriptions/listen` subscription?**

That depends on your transport under SEP-2575, the Model Context Protocol proposal created 2025-06-18.

- **HTTP:** close the SSE (server-sent events) response stream that the server opened for the listen request. Closing it ends the subscription.
- **STDIO:** send a `notifications/cancelled` notification that references the listen request's ID. The server MUST then stop sending notifications for that subscription.

STDIO needs the explicit message because it has one shared channel and no per-request stream that you could close. SEP-2575 is a Final, historical document, and the current MCP specification takes precedence over it where the protocol has changed since finalization.